The fixed thinking budget, written `thinking: ['type' => 'enabled', 'budgetTokens' => N]` in the Anthropic PHP SDK, has two statuses on Claude 4.6+ models. Opus 4.6 and Sonnet 4.6 treat it as deprecated. Fable / Mythos 5/5.1/5.2, Opus 4.7+ and Sonnet 5+ have removed it and answer with a 400 if it is sent. Adaptive thinking, where Claude decides when and how much to think, takes its place on every one of these models.

```php
// 400 on Fable / Mythos 5/5.1/5.2, Opus 4.7+, Sonnet 5+
thinking: ['type' => 'enabled', 'budgetTokens' => 4000],

// Replacement
thinking: ['type' => 'adaptive'],
```